Data models, backend logic and a working UI (user interface) make up the full-stack project that a user can get by describing what they want to build, according to a listing in the claude.com marketplace. The user supplies the description, and the app builder named in the listing does the generating. That builder is Base44, and the listing is the one for the Base44 connector, which brings Base44 app creation into Claude.